The `tool_result` block, which returns a tool's output to Claude in a `user` turn, remains where outside data belongs when a Messages API application also uses mid-conversation system messages (`role: "system"` entries within `messages`, on select models). Tool output, retrieved documents and web pages stay in these blocks and do not move into a system message, where they would receive operator-level authority. Using the feature does not retire Anthropic's "Mitigate jailbreaks and prompt injections" guidance, which should still be followed.